A dog trainer wants clients to book classes from a laptop or a phone. She already uses Claude, but she has no database, no sign-in system and nowhere to host anything. She also wants to be able to look at the finished app and adjust it herself.

Bubble, listed as a plugin in the Claude marketplace, fits this case. It lets users build web and native mobile apps on Bubble from Claude. The database, user accounts and hosting are included, so the trainer does not have to find those pieces separately. Every part of the app can be seen and changed visually, which covers her wish to make adjustments. The plugin's page in the Claude marketplace has an "Add to Claude" link, and the connection it provides is called the Bubble MCP, currently in beta.